**Q: Is Claude Opus 5 the top-tier Claude model, and does it cost more than Claude Opus 4.8?**

No on both counts. The Fable models remain the highest-capability tier, and Claude Opus 5 is priced the same as Claude Opus 4.8: $5 input / $25 output per million tokens. That is half the cost of Claude Fable 5.1, which runs $10 / $50.

Claude Opus 5 is aimed at complex agentic coding and enterprise work. It is a step-change over Opus 4.8, strongest on deep reasoning, agentic and long-horizon work, and test-time compute scaling. As an upgrade from 4.8 it is drop-in, with the same feature set. It is no longer the newest Opus, though: Claude Opus 5.5 followed it, and Claude Opus 5.6 is current.